Two charges make up the bill for an agent session that Anthropic prices: the tokens consumed, and the time the session spends running. The first follows the chosen Claude model's ordinary token prices, with prompt caching multipliers applied identically, so no single cache read figure covers all models. Claude Sonnet 5 and Claude Sonnet 5.6 both charge $2 per million base input tokens, yet their cache hits cost $0.20 and $0.10 per million. The second charge is called session runtime. This is how Claude Managed Agents is billed, except on Amazon Bedrock, where AWS does the billing.